A review comment about lines 5-6 of a file should link to lines 4 through 7, so the linked range shows one line above and one line below the code under discussion. One line of context on each side is the minimum, and the range stays centered on the line that the comment concerns. Line ranges in these GitHub links take this form:

```
L[start]-L[end]
```

Claude is given this rule for inline pull request comments by `/code-review`, the command of the code-review plugin in the anthropics/claude-plugins-official repository.